Staff at a catering company draft event proposals in Claude Docs. The print shop that binds them accepts only Word files, so an office assistant copies each proposal into a word processor and repairs the layout. The company's developer wants to automate the conversion.

The Compliance API has a fitting capability. On October 8, 2026, it gained the ability to download Claude Docs documents as Word files, in beta. The feature belongs with the Compliance API's retrieval of files and artifacts.

With it, the developer's script can download a proposal in Word format through the Compliance API and pass the file to the print shop, with no manual copying. Because the download launched in beta, the developer checks a few converted proposals before retiring the assistant's routine.